**`/usage` then `/exit`: closing out a run in a Claude Code effort comparison**

`/usage` and `/exit` are the last two steps of each run when comparing Claude Code effort levels, the settings that govern how many resources the model spends. Once Claude hands the work back, `/usage` shows the session's token total, which you write down. `/exit` then ends the session so the next level can be launched fresh in its own folder.

```text
/usage
/exit
```